**Decision Guide: Choosing a Skill in MongoDB (Self-Managed MCP)**

Four of the skills in MongoDB (Self-Managed MCP), a Claude marketplace plugin, deal with everyday application work. Their descriptions separate them by the kind of request being made.

**Is the goal to get a query written?** That is the job of mongodb-natural-language-querying. It turns a natural-language request into a read-only MongoDB query (find) or an aggregation pipeline, drawing on collection schema context and sample documents.

**Is the goal to make a query faster?** The mongodb-query-optimizer skill helps with query optimization and indexing. Its description carries a condition: it is to be used only when the user asks for optimization or performance. Sample triggers include "How do I optimize this query?", "How do I index this?" and "Why is this query slow?". A plain request to write a query does not meet that condition.

**Is the shape of the data in question?** The mongodb-schema-design skill covers schema design patterns and anti-patterns. Its description names four situations: designing data models, reviewing schemas, migrating from SQL, and troubleshooting performance issues caused by schema problems.

**Is the client's connection code in question?** The mongodb-connection skill optimizes client connection configuration, meaning pools, timeouts and patterns, for any supported driver language.

Performance appears under two of these skills. An explicit question about optimizing or indexing a query belongs to mongodb-query-optimizer, while slowness that traces back to the schema belongs to mongodb-schema-design.